While tidying server records, a systems administrator at a charity finds a sign-up site for a campaign that ended long ago. It is still online, and no team claims it. He is tempted to leave it alone.

Anthropic's guidance "Preparing your security program for AI-accelerated offense" recommends decommissioning unused systems, because legacy services with no clear owner are typically also unpatched. The principle behind the advice is that the smaller the exposed surface, the less there is to attack.

For the systems that stay, Anthropic recommends minimizing what each service exposes, in two ways. One is default-deny network ingress, under which incoming traffic is blocked unless it has been explicitly allowed. The other is limiting API surface area to what is actually required. The administrator should shut the abandoned site down and apply both measures to the charity's remaining services.